**How Claude addresses a message when a name is ambiguous**

Sometimes more than one of your Claude Code sessions goes by the same name, and sometimes Claude Code is unable to check every place where your sessions run. In either case a cross-session message is not addressed by name only, unlike the simple case of a single live session with that name, where nothing more is needed for delivery. Claude marks every row of its session listing with an extra value and includes that value when addressing the message. This value is the short identifier.